**I thought MCP Working Groups were completely separate from the contributor roles. Can't anyone who shows up lead one?**

No, the two are linked. SEP-2148, "MCP Contributor Ladder" (created 2026-01-15), is a companion to SEP-2149, "MCP Group Governance and Charter Template", the proposal that defines how the Model Context Protocol project's Working Groups (WGs) and Interest Groups (IGs) operate.

They meet in two places. Leading a WG or IG requires Member status on the ladder, a role for established, active contributors with a minimum of 2-3 months of meaningful contributions. In the other direction, taking part in a group is a recognized pathway to advancing on the ladder. You can participate first and lead once you are a Member. SEP-2148 is Final, a historical record of the design as accepted.